`/litigation-legal:customize`, a skill in Anthropic's claude-for-legal repository, carries a guardrail titled "Flag internal inconsistency." If a requested change would leave the litigation practice profile at odds with itself, Claude is told to flag the tension. The skill gives two examples: a plaintiff-only side combined with a defense-only roster of outside counsel (OC), and a "high volume" portfolio with no matter workspaces configured.